**Reading `organization_installation_preference`: a three-step fallback**

`organization_installation_preference` reports the organization-wide installation value of a plugin in the Claude Enterprise Plugins API. The first of these that exists supplies it:

1. The plugin's own organization-wide setting.
2. The default of the plugin's marketplace.
3. `not_available`.

Its companion field `organization_installation_preference_inherited` is `true` while the marketplace default is the origin. Giving the plugin an organization-wide value stops the inheritance, and removing that setting brings it back.